An aquarium-keeping advisor has just had Claude condense a long chat about cloudy water, and its developer is about to paste the recap into the system prompt while leaving the old turns where they are. On-demand compaction, the Claude API beta that produced this recap, works differently. The response holds a `compaction` block, a signed summary that stands in for the messages it covers.

The application rebuilds `messages` in three moves. It deletes the messages that were summarized, puts the block at the very front, and adds the hobbyist's next question after it. Claude then receives the summary in the position that the old exchange occupied. The block must go back unchanged, `signature` included, and the request that carries it needs the `compact-2026-09-04` beta header.